# Briefing note: employee representation in an international expansion plan

**Subject.** How the international-expansion skill, in the employment-legal plugin of Anthropic's claude-for-legal repository, handles employee representation, a topic covering works councils, unions and collective bargaining.

**No stored answer.** The skill holds no country reference table. Its reasoning is that these obligations, like the rest of substantive local employment law, depend on the country, the role and headcount, and the industry, and that they change frequently. Claude is directed to regard every country as needing verification and not to depend on the skill's own knowledge.

**The internal input.** HR supplies one relevant fact. Legal asks whether the new hire's day-to-day manager will be local or remote from headquarters, since in some jurisdictions this bears on the employee-representation analysis and on the terms of the employment agreement.

**The external questions.** Item 6 of the outside-counsel briefing request asks:

- whether works council, employee representation, union or collective bargaining requirements exist;
- at what headcount they are triggered;
- which consultation or co-determination rights apply;
- whether a sectoral collective agreement covers the company even though it is not unionized.

**Repeat jurisdictions.** Earlier advice on a country does not remove the step. If the team has asked about the jurisdiction before, the briefing is still sent, and the skill describes it as "a currency check, not a first contact."

**Tracking.** The representation questions do not get a tracker entry of their own. The whole briefing request enters the expansion tracker as one item, with Outside Counsel as owner, a status of open, and the full agenda in the questions field.